**`auto` versus `any` in Claude's `tool_choice`: aren't they the same? Claude picks the tool either way.**

They differ on whether a reply with no tool call is allowed. Say a Messages API request offers `get_order_info`, `send_email` and `create_invoice`. With `{"type": "auto"}`, Claude has four possible moves: call one of those three tools, or respond without calling anything. With `{"type": "any"}`, the last move is gone. Claude still selects among the three, but it must call one.

Model support differs too. `auto` works on all Claude models. `any` is a form of forced tool use, which returns a 400 error on Claude Fable 5.2 and 5.1, Mythos 5.2 and 5.1, Opus 5.6 and 5.5, and Sonnet 5.6 and 5.5. Other models, such as Claude Opus 5, accept it.